There is no guaranteed number of seconds after which a memory written in one self-hosted Claude Managed Agents session (beta) appears in another running session. The writer must sync, and the reader must sync too. A session making no tool calls does not sync again until its final sync, with one partial exception: at the moment it goes idle, its changed files are uploaded immediately, though downloads and deletions are skipped. That idle-time upload is performed by SDK workers, that is, `EnvironmentWorker`.